**Managed settings and sandbox host access**

Managed settings are the Claude Code settings that an admin edits, and in some setups they are the only place a host can be added for Bash sandboxing. A host here is a website or server that a sandboxed shell command tries to reach. The sandbox network proxy signals this situation with the reason `only managed settings can add it`. The user can't fix that refusal alone; an admin needs to add the host to managed settings.